`session.deleted` is the event that the beta Claude Managed Agents event stream on Amazon Bedrock emits when a session has been deleted. Its object type is `BetaManagedAgentsSessionDeletedEvent`, and it has three fields: `type` (the value `"session.deleted"`), `id` (a string) and `processed_at` (a date-time string giving when the session was deleted). The event terminates any active event stream, and no further events are emitted for that session.